Lucía, a product manager who prototypes on the side, is on a train and changes models for her coding session from her phone. She had saved a preferred level of effort for the first model but never chose one for the second, and she wonders which level applies now.

Claude Code 2.1.332 changed how this case is handled. For model switches made from the Claude mobile app or claude.ai, Claude Code keeps the effort level saved for the previous model when none is saved for the new one.

Lucía's switch meets both conditions: it came from the Claude mobile app, and the new model has no saved level. The level she saved for the previous model is therefore kept. If she wants a different one, the `/effort` command sets the effort level.